**`/reload-plugins` and plugins installed outside the session**

`/reload-plugins` stopped being necessary in two situations with Claude Code 2.1.337, released December 4, 2026. When a plugin was installed by running `claude plugin install` in another terminal, or when a SessionStart hook installed it, a session that was already open could load that plugin without the user running the reload command.